After a rebrand, the team behind a gardening advice app wants to change the name of the identity that its deploy pipeline uses. It looks like a one-word edit in Terraform, but the old identity can't be cleared away first.

With the Anthropic Terraform provider on the Claude API, renaming an `anthropic_service_account` replaces the account. The API won't archive the old account while a federation rule still targets it. A federation rule is what lets the pipeline's workflow act as that account, so one is pointing at it here.

Setting `create_before_destroy` in the resource's `lifecycle` block handles the ordering:

```hcl
resource "anthropic_service_account" "ci" {
  name        = "garden-ci"
  description = "Deploys the garden team's agents from CI."

  lifecycle {
    create_before_destroy = true
  }
}
```

The replacement account is then created before the old one is removed.